No Kubernetes cluster exists at a small CAD-conversion shop. It has a handful of virtual machines and a shell script that boots a throwaway container. The owner wants each Claude Managed Agents (beta) session to get a fresh self-hosted sandbox without adopting an orchestrator.

The spawn script setup matches what the shop already has. The `ant` CLI claims work and calls the shop's script, and the script launches a sandbox on any platform.

Two other setups give one sandbox per session, and they differ in who claims the work:

* **Helm chart on Kubernetes:** Anthropic's dispatcher claims work and starts a pod for each session on your cluster.
* **SDK poller:** your own code both claims the work and launches the sandbox.

If the shop later wants the claiming logic inside its own application, the SDK poller is the option for that.